**New to Zebra BI here. When Claude makes a "data story" with it, what do I actually get back?**

The `data-story` skill in the Zebra BI plugin for Claude takes a dataset and turns it into an IBCS data story that is told right in the conversation. The story has a set shape: one key message, then supporting messages, and a single Zebra BI dashboard with a chart for each. The skill can work from a CSV or Excel file as its input.